**Q: I'm wiring message threads into our agent by hand. Which request parameters have to stay identical from turn to turn?**

Message threads, a beta feature of the Claude Messages API that keeps a conversation server-side so you send only new messages, have a set of fixed fields. Send each with the same value on every request of the thread:

- `model`
- `tool_choice`
- `thinking`
- `mcp_servers`, apart from each server's authorization token
- `context_management`
- `output_config`
- the `skills` inside `container`
- top-level `cache_control`
- the set of `anthropic-beta` values, which always includes `message-threads-2026-08-12`

Fixed differs from create-only: `system` and `tools` appear on the first request alone, whereas fixed fields are repeated unchanged. A difference in any fixed field produces a 400 `thread_fingerprint_mismatch`.